# Which Google Cloud endpoint counts tokens for Claude?

Google Cloud has two separate endpoints for the Token Count API, the call in Claude's beta Messages API that counts a Message's tokens without creating it. One belongs to the Google managed offering and the other to the Anthropic managed offering. The choice follows from which offering your application uses, and it decides the URL, the environment variables and the place of the API version.

| | Google managed | Anthropic managed |
|---|---|---|
| Host | `aiplatform.googleapis.com` | `claude.googleapis.com` |
| Project variable | `$ANTHROPIC_VERTEX_PROJECT_ID` | `$ANTHROPIC_GOOGLE_CLOUD_PROJECT` |
| Location | `global` | `global` |
| End of path | `publishers/anthropic/models/count-tokens:rawPredict` | `workspaces/$ANTHROPIC_GOOGLE_CLOUD_WORKSPACE_ID/invoke/v1/messages/count_tokens` |
| API version | body field `"anthropic_version": "2026-10-21"` | header `anthropic-version: 2026-10-21` |

**If you use the Google managed offering,** build the URL from your project ID and the `global` location, and write the version into the JSON body under the underscored name `anthropic_version`. No workspace ID appears in this address.

**If you use the Anthropic managed offering,** the URL needs a workspace ID as well as a project, and the version travels as the hyphenated header. That header style matches token counting requests on Amazon Bedrock, Claude Platform on AWS and Microsoft Foundry, which leaves Google managed as the one of these five platforms that carries the version in the body.

Authentication does not separate the two. Both send the same header, holding a token that the gcloud CLI issues from application default credentials:

```bash
-H "Authorization: Bearer $(gcloud auth application-default print-access-token)"
```

Because the credential line is identical, a script moved from one offering to the other keeps it and changes the host, the path, the variables and the version placement.